Owen, a backend developer, has been hand-writing one-line labels for fragments of a large codebase so that search can tell them apart. With hundreds of fragments left, he wants the step automated.

Contextual Embeddings, from the Claude Cookbook contextual retrieval guide (September 13, 2024), replace the manual labels. For each chunk, the procedure is:

1. Send Claude both the chunk and the full file that contains it.
2. Ask Claude for a concise explanation of what the chunk contains and where it fits in the overall file.
3. Prepend that context to the chunk.
4. Embed the combined text with the embedding model, which is Voyage AI's `voyage-2` in the guide's `VectorDB` class.

The full file has to be in the request, since it supplies the surroundings that the fragment lacks. Order matters too: the context is attached before embedding, so that it shapes the vector Owen stores.